**`count_tokens()` and the advisor model**

`client.beta.messages.count_tokens()` in the Claude Python SDK counts input tokens for a request. When the request includes the beta advisor tool (`advisor_20260301`), the figure covers only the executor model's first-iteration input, so the advisor's input is left out. Calling the method again with `model` set to the advisor model and the same messages yields a rough advisor estimate. The TypeScript name is `client.beta.messages.countTokens()`, the CLI command is `ant beta:messages count-tokens`, and the curl endpoint is `POST /v1/messages/count_tokens`.